# Decision guide: using your own access with Claude Tag

Claude Tag brings Claude into Slack. When a task needs your personal connectors, meaning the tools connected to your own account, there are two places to run it.

**Choose a one-to-one DM with `@Claude` when the task is yours alone.**
- This applies to members who have connected a Claude account. DMs from members who haven't are handled separately.
- The session runs on your claude.ai account and uses your personal connectors.
- The work is attributed to you, with one exception: a pull request opened from a DM is authored by the Claude GitHub App.
- The option may be unavailable, since an Owner can switch off DMs organization-wide.

**Choose a channel thread when colleagues take part.**
- Claude draws on your personal connectors only for tasks that are yours, and not until you allow it.
- Your permissions apply, and the work is recorded under your name.
- A colleague who asks Claude for something in your task's thread gets the channel's own access. Your connectors don't serve that request.
- Claude Tag is designed to follow you, the connector's owner. Messages from others in the thread are treated as information for the task rather than as instructions.
- You can end the work by telling Claude to stop in that thread.

| Question | One-to-one DM | Personal connectors in a channel |
| :- | :- | :- |
| Precondition | Claude account connected, DMs not turned off | You allow the use |
| Recorded under | You, except pull requests | You |
| Others' requests | None, as the DM is one-to-one | Run with the channel's access |